Ghana, Kenya, and Zambia were the three countries named as possible next markets for a legal-tech nonprofit whose Claude-powered WhatsApp helpline serves litigants in India. Talks about expanding there had already begun when Anthropic published its customer case study on the organization. That nonprofit is Adalat AI, which supports judges and court staff and gives families access to information about their own cases.